Agent Skills and MCP servers appear side by side in Anthropic's comparison of ways to extend an agent. Agent Skills provide procedural knowledge and scripts, load on demand, and cost about 100 tokens of context per skill until triggered. Their trade-off is that they depend on a well-written description to trigger. MCP servers provide connections to external tools and data, load when the agent calls them, and have a context cost that varies. Their trade-off, in Anthropic's words, is that they "Provide access, not know-how."